A consultant ships the same code-review agent to several clients. He wants one Python file to declare its helper agents, pull in extensions that sit in a folder on disk, and set up its sandbox.

Three `ClaudeAgentOptions` fields in the Python Agent SDK cover these needs. The `agents` option defines subagents programmatically, as a `dict[str, AgentDefinition]`, and defaults to `None`. The `plugins` option loads custom plugins from local paths. It takes a `list[SdkPluginConfig]` and defaults to `[]`. The `sandbox` option configures sandbox behavior programmatically through a `SandboxSettings` value and defaults to `None`.

```python
options = ClaudeAgentOptions(
    agents=review_agents,      # dict[str, AgentDefinition]
    plugins=local_plugins,     # list[SdkPluginConfig]
    sandbox=sandbox_settings,  # SandboxSettings
)
```

He builds those three values earlier in the file and passes `options` to `query()`.